**Q: Porting older code to Claude Fable 5.2. It sends thinking type `enabled` and gets a 400. I only wanted to try `block_binding`. What now?**

Change the type to `adaptive`. Claude Fable 5.2 returns a 400 for `enabled`, and on any model that runs the preserved-thinking check (the match between a replayed thinking block and its conversation), `adaptive` is the type that goes with `block_binding`:

```json
"thinking": {"type": "adaptive", "block_binding": {"prefix_mismatch_behavior": "drop_block"}}
```

`block_binding` is beta, so also send `anthropic-beta: thinking-binding-controls-2026-08-01`. Adaptive is the default on Claude Fable 5.2 as well: a request without a `thinking` key already runs that way, so spelling it out on such requests just gives `block_binding` a place to sit.